A `/brief` answer from the Legal plugin in Claude Cowork should be verified before anyone acts on it, and that job falls to the user, who signs the reply. The check has four steps:

1. Find what the question reopens, using the brief's list of affected parts of the prior review.
2. Click the citation on the claim being relied on.
3. Read the cited line and confirm that the brief quoted it correctly.
4. Make the call.